**Q: Our agent list in Claude Managed Agents looks cluttered. How do I get rid of entries, and is it risky to sweep up the ones that seem unused?**

The only end-of-life operation is archiving, with `POST /v1/agents/{id}/archive`. Agents have no `delete`, so archived is the terminal state of an agent's lifecycle.

A sweep based on "seems unused" is risky. Archiving is one-way: no unarchive operation exists, and once an agent is archived, every attempt to reference it from a new session is blocked. If something in production still creates sessions against an agent you archived, those session creations stop working and you can't restore that agent. Never archive a production agent as routine cleanup. Reserve the call for agents that you are sure no new session will need.